**Getting a 403 when Claude touches our TRES settings. What's missing, and can I fix it by rewording the request?**

Rewording is not the listed fix, because the problem is access. According to the tres-settings-management skill in the TRES Finance plugin for Claude Code, a 403 or "Permission denied" error from the TRES MCP GraphQL API means that the user lacks the `admin:*` permission. The resolution that the skill gives is to contact your org admin and have them grant you access.